An operations lead at a design agency keeps a spreadsheet of the company's Claude organization settings and compares it by hand whenever a feature seems to appear or vanish. The Compliance API already records those changes. `GET /v1/compliance/activities` lists activities for the authenticated tenant, and a `ClaudeOrganizationSettingsUpdated` activity in the `data` array carries an `updates` array. Each entry has a `type` string naming the setting that changed. Entries typically also have `previous_value`, the value before the change, and `current_value`, the value after it:

```json
{
  "type": "claude_ai_chat_sharing_enabled",
  "previous_value": true,
  "current_value": false
}
```

Both value fields are optional and can be null, so her script has to tolerate missing values. Their shape depends on the setting: a boolean, string, number, array or object. A page can hold fewer than `limit` activities, so the script keeps paging until `has_more` is `false`.